**Glossary: risk detection terms in self-hosted Claude Managed Agents**

**Risk detection.** A feature, configured in the console on your own server, that reviews the sessions of the agents you select and reports what it finds for each risk and agent.

**Check.** One run of that review. A check sends the content of recent sessions to your inference provider, and you are billed for the calls.

**Check running.** The status that the console's **Risk detection** page displays from the start of a check until its end. Expect it to stay up for as long as several minutes.

**Row.** The unit of the results list that appears once a check has finished. Each row pairs one risk with one agent, and high-risk rows are placed first.

**Finding.** What the check concluded about a session. To reach it, select a risk and then one of its sessions. The finding is shown together with its evidence and a recommended fix.

**Auto-pause.** A separate setting under **More actions** on the **Risk detection** page that lets risk detection pause agents automatically.

**Pause.** The state that **Auto-pause** puts an agent in. All of the agent's running sessions stop, new sessions are blocked, and the sandboxes of all its sessions are ended. The loss of the sandboxes outlasts the pause, since resuming the agent doesn't restore them.

**`serve: false`.** The value placed under `risk_detection` in the server's settings file to turn the feature off on the server once the change is applied. Paused agents must be resumed beforehand, because the console can't resume them afterward.

**`CMA_RISK_DETECTION__SERVE`.** A line that may be present in `.env` on Docker Compose. It overrides the settings file. For `serve: false` in the file to take effect, delete the line and follow the Docker Compose restart step.